**A delivery arrives before the routing table knows about it**

Sofia's gateway learns about new subscriptions a little after the agent creates them. Now and then an event shows up for an identifier that the gateway cannot place yet. The Model Context Protocol Events Extension (SEP-3415, created 2026-10-05, status Final) covers this race in webhook delivery.

Verification is not the problem, because the client supplies the secret, so even the first delivery can be verified. For a subscription `id` that it cannot yet route, the receiver SHOULD return a retryable status, `503` or `425 Too Early`. The MCP server's retry and backoff redelivers, and `webhook-id` deduplication and cursor replay make this safe.

The rule applies to events and to `gap` (events skipped) and `terminated` (subscription ended) envelopes. It excludes the `verification` envelope, which on a first subscribe always arrives before the receiver has the `id`. Sofia's gateway answers that one by echoing `challenge` in a `2xx` body.